Yusuf's tutoring app summarizes long lessons to stay within the context limit. The summaries waste space on greetings, repeat the tutor instructions that his code already sends with every request, and give the first exercise as much room as the one the student is stuck on now.

He can borrow from the `<compression-rules>` block in the Claude Cookbook's "Session memory compaction" recipe (Claude API, Python, `claude-sonnet-4-6`). That block belongs to the session memory prompt, which asks Claude to condense a conversation into a structured summary. Its first three rules are:

```
- Weight recent messages more heavily—the end of the transcript is the active context
- Omit pleasantries, acknowledgments, and filler ("Sure!", "Great question")
- Omit system context that will be re-injected separately
```

The current exercise gets priority because the transcript's end is the active context. The tutor instructions stay out because Yusuf re-injects them separately.